**Q: What are the C2, C1, B and A codes in the `rfq-to-quote` intake form?**

They are values of `geometry_path`, which step 2 of the `rfq-to-quote` skill in Claude for Manufacturing assigns to each line of a request for quote:

- `C2`: drawing
- `C1`: STEP file
- `B`: prior part
- `A`: text only
- `none`

Step 2 extracts the RFQ into the intake form. Besides classifying each line, it flags missing items and ambiguous items separately and records how every tolerance was read. A package with several attachments counts as one inquiry.